**Q: Command to roll up graded skill-creator runs into summary stats? And what does it output?**

Run the aggregation script from the skill-creator directory:

```bash
python -m scripts.aggregate_benchmark <workspace>/iteration-N --skill-name <name>
```

This command comes from the skill-creator skill in Anthropic's claude-plugins-official repository, where it follows the grading of each run. Here `<workspace>/iteration-N` is the directory holding one iteration's test results, and `<name>` is the skill's name. The script produces two files, `benchmark.json` and `benchmark.md`. They report pass_rate, time and tokens for each configuration, such as the with-skill runs and their baseline, given as mean ± stddev along with the delta.